September 1, 2027 is the earliest date on which Anthropic could retire the verification-gated model that it released on September 1, 2026. Retirement may come later than that, but not before. The model is currently marked Active, with the qualifier that verification is required: an organization must be verified through one of Anthropic's verification programs, such as the Cyber Verification Program, to use it. These dates and this status belong to Claude Mythos 5.1, whose Claude API model ID is `claude-mythos-5-1`.